A 200-word cap limits the body of a business-facing contract summary, but one element does not count toward it. The block listing escalation status and unrouted approvers sits outside the limit because it is considered housekeeping rather than narrative. The prose written for the stakeholder still has to respect the cap. Anthropic's claude-for-legal repository sets out this exemption as the "Word-count carve-out" in `stakeholder-summary`, a skill of the commercial-legal plugin.